**`content_scan` as the gate in a release pipeline**

`content_scan` on a plugin version decides whether a Claude Enterprise Plugins API release pipeline may pin or promote that version. Two results pass: `null`, meaning there is no scan to check, and `completed` with an assessment of `pass` or `warn`. With any other result, a new build is not promoted in that run. The pipeline keeps the blocked version's ID and still proceeds to the step that sets `served_version_id`, sending the version it wants served.